Priya runs a small bakery chain and needs someone to rebuild its online ordering site. She has never hired an outside firm, and she wants a shortlist and some prices before she commits to anyone.

The Clutch.co listing in the Claude marketplace addresses this kind of search. Clutch says that it brings B2B service-provider discovery into Claude. B2B means business-to-business, so the providers are companies that sell their services to other companies, such as Priya's. The listing's tagline names three steps: "Find agencies, get quotes, and hire a trusted company for your next project". Priya's project needs all three. To start, she opens the Clutch.co page in the Claude marketplace and selects "Add to Claude".